**Q: What event should my client listen for when a sandbox gets swapped out? I see a gap of a few minutes in long turns on self-hosted Claude Managed Agents.**

There's nothing to listen for, because the client receives no event for the switch. If the gap comes around the one-hour mark, it fits the sandbox time limit. On Kubernetes and Docker Compose, a sandbox stops after about 1 hour, even partway through a turn, and no setting changes that.

The turn isn't over when this happens. It carries on in a new sandbox, which usually starts within about 2 minutes on Docker Compose and within about 6 minutes on Kubernetes. Allow for a pause of that length in any timeout your client applies to a long turn.